**`is_error` in `claude -p` JSON output**

`is_error` is the field to check before using `result` in the output of Claude Code's `claude -p --output-format json`. It is `true` when an API error, such as a failed sign-in or a rate limit, ends the run. In that case the `subtype` field still reads `"success"`, so `subtype` cannot reveal the failure. Checking `is_error` first keeps a script from treating an error as Claude's answer.

```bash
claude -p "Summarize this project" --output-format json | jq '.is_error'
```